"In process" labels the self-hosted Claude Managed Agents (beta) layout in which the worker that claims a session also runs that session's tool calls. Those calls use one shared working directory. The self-hosted sandboxes quickstart is an example: it has a single `ant` CLI worker that polls continuously and runs every session in one process. For stronger isolation, the alternative is one sandbox per session.